# Code review: a script that fetches a Managed Agents session from Amazon Bedrock

The draft below is meant to call Get Session (Amazon Bedrock), the beta Claude API endpoint that retrieves one Managed Agents session.

```bash
curl https://bedrock.$AWS_REGION.amazonaws.com/anthropic/v1/sessions \
    --aws-sigv4 "aws:amz:$AWS_REGION:bedrock" \
    --user "$AWS_ACCESS_KEY_ID:$AWS_SECRET_ACCESS_KEY"
```

**Comment 1: the URL names no session.** The route is `GET /anthropic/v1/sessions/{session_id}`. The session's unique identifier is a string path parameter, so it belongs at the end of the URL.

**Comment 2: the session token is absent.** The regional host and the SigV4 signing string `aws:amz:$AWS_REGION:bedrock` are right. The reference example also passes the AWS session token in an `x-amz-security-token` header, which this draft omits.

**Comment 3 (non-blocking): the Anthropic headers.** Both `anthropic-version`, a string, and `anthropic-beta`, an array of `AnthropicBeta` values, are optional on this endpoint. The reference example sends `2026-10-21` for the first and `managed-agents-2026-04-01` for the second, and I suggest matching it.

The revised command:

```bash
curl https://bedrock.$AWS_REGION.amazonaws.com/anthropic/v1/sessions/$SESSION_ID \
    -H 'anthropic-version: 2026-10-21' \
    -H 'anthropic-beta: managed-agents-2026-04-01' \
    --aws-sigv4 "aws:amz:$AWS_REGION:bedrock" \
    --user "$AWS_ACCESS_KEY_ID:$AWS_SECRET_ACCESS_KEY" \
    -H "x-amz-security-token: $AWS_SESSION_TOKEN"
```

**Comment 4: document the inputs.** The revised script reads five environment variables: `AWS_REGION`, `SESSION_ID`, `AWS_ACCESS_KEY_ID`, `AWS_SECRET_ACCESS_KEY` and `AWS_SESSION_TOKEN`. Please list them at the top of the file.